An equity analyst spends his weeks condensing long company filings into short briefs. Before trusting an AI model with that kind of reading, he wants to know whether it learned on documents like his or only on artificial exercises.

For Claude 2.1, Anthropic described the training in its December 6, 2023 article "Long context prompting for Claude 2.1." The company said the model was trained using large amounts of feedback on long document tasks that its users find valuable, and its example was summarizing an S-1 length document, one as long as the filings the analyst reads. According to Anthropic, the data included real tasks performed on real documents. The training aimed at two things: making fewer mistakes and avoiding the expression of unsupported claims.